`ANTHROPIC_WORK_ID` names the work item that a worker claimed in self-hosted Claude Managed Agents (beta), and `ANTHROPIC_SESSION_ID` names the session behind that item. The `ant beta:worker poll` poller fills in both for the script given to `--on-work`. A third variable, `ANTHROPIC_WORK_SECRET`, is handled differently. It carries the work item's secret for its session, the poller leaves it unset, and forwarding it is a step you perform yourself.